A truncated run carries no metric values in a hillclimb eval report (claude-api skill, state schema v2): its `scores` is `{}`. The same holds for any repetition whose outcome is something other than `'ok'`. Such a repetition states its outcome in a string field, for instance `'truncated'`, and repetitions that are ok omit that field. Code reading `state.json` can therefore expect empty scores wherever the field appears. It is the optional `status` field on `RepResult`.